When estimating the cost of resending refused Claude batch requests to a second model, include the charge for writing any prompt cache one more time. The retry bears that cost itself. The reason is that a request declined by a safety classifier inside a Message Batch (stop reason `refusal`) returns without a fallback credit token for the retry to use.